Anthropic's post "Multi-agent coordination patterns: Five approaches and when to use them," published April 10, 2026, describes two hybrid designs. The first, which it calls common, uses orchestrator-subagent (a coordinator dispatching bounded subtasks) for the overall workflow and shared state (a store that all agents read and write) for a collaboration-heavy subtask. The second uses a message bus, a publish-and-subscribe layer, for event routing, with agent team-style workers handling each event type.